**`mcp-server-dev` plugin**

`mcp-server-dev` is an official plugin that a developer installs in Claude Code. It walks the developer interactively through building, testing, and packaging an MCP (Model Context Protocol) server, and it uses the Claude docs as its reference. The plugin lives in the `anthropics/claude-plugins-official` repository on GitHub:

```
https://github.com/anthropics/claude-plugins-official/tree/main/plugins/mcp-server-dev
```